SEP-1850 was a process change recorded in revision 2026-07-28 of the Model Context Protocol (MCP) specification. It formalized a SEP workflow based on pull requests (PRs). Under it, SEPs were written as markdown files in the `seps/` directory, their numbers were derived from the PR, sponsors were given defined responsibilities, and each SEP's status was managed through PR labels.